One engineer at a fintech startup is leading a database migration and needs a much larger Claude allowance for a few weeks. The developer who maintains the admin tooling wants to grant the exception without changing the cap for the engineer's whole team, then reverse it later.

On Claude Enterprise, the Spend Limits API does this with a per-user override. `POST /v1/organizations/spend_limits` pins the member to a specific spend limit, regardless of what they would otherwise inherit from their group, seat tier or organization default.

When the migration ends, `DELETE /v1/organizations/spend_limits/{spend_limit_id}` removes the override, and the engineer returns to the inherited limit. If no inherited limit exists, the deletion leaves the engineer unlimited, so the tooling should account for that outcome. Both calls need an Enterprise Admin API key with the `write:spend_limits` scope.